A backend developer at a recruiting agency already runs a Node web server built on Express and wants interview transcripts from Zoom to arrive through that same server. The RTMS SDK quickstart in the partner-built Zoom plugin (anthropics/knowledge-work-plugins) shows how to mount the `@zoom/rtms` webhook handler as an Express route. RTMS streams meeting media, and Zoom announces each stream with a "started" webhook event.

```javascript
import rtms from "@zoom/rtms";
import express from "express";

const app = express();
app.use(express.json());

const RTMS_EVENTS = ["meeting.rtms_started", "webinar.rtms_started", "session.rtms_started"];

app.post('/webhook', rtms.createWebhookHandler(({ event, payload }) => {
  if (!RTMS_EVENTS.includes(event)) return;

  const client = new rtms.Client();

  client.onTranscriptData((data, timestamp, metadata) => {
    console.log(`${metadata.userName}: ${data.toString('utf8')}`);
  });

  client.join(payload);
}, '/webhook'));

app.listen(3000, () => {
  console.log('Server running on port 3000');
});
```

The app enables `express.json()` first. The callback returns early for any event that is not a started event; otherwise it creates a client, registers `onTranscriptData` and joins with the payload. The path `'/webhook'` appears twice: as the route and as the handler's second argument.